**Can I tell whether a user who ran out of usage is able to buy credits?**

*I'm building a UI on the TypeScript Agent SDK. When someone's claude.ai subscription runs dry, I'd like to show a "buy credits" hint only if it makes sense for them.*

Two booleans in `rate_limit_info` on the `SDKRateLimitEvent` cover this. `canUserPurchaseCredits` says whether the authenticated user can buy credits for the account. `hasChargeableSavedPaymentMethod` says whether a saved payment method is on file. Both appear on credits-required rejections, where `errorCode` is `"credits_required"` because the subscription's included usage is exhausted. On any other rate-limit event, these two fields and `errorCode` are all absent, so check `errorCode` before reading them. All three require Claude Code v2.1.181 or later.